A team that wants Claude working next to it inside Slack, in the channel where its members already talk, can add Claude to that channel and bring it requests by writing @Claude. Anthropic's product for this is Claude Tag. It carried a beta label when Anthropic described it on September 24, 2026, in the announcement of personal connectors for channels.